Higher quality, then lower cost, then fewer changes from the baseline: this ordering picks the winner when speed alone can't. It applies to a Claude API workload whose configurations (combinations of model, effort and thinking) are compared on an eval and turn out inseparable under the pre-chosen test for a difference in seconds. The order is written down before the first comparison as decision rule 5 of the measured latency search, the rule for settling a tie.